**Mod (Claude Code): required files**

A mod in Claude Code is a plugin directory, and three files in it are required. `.claude-plugin/plugin.json` is the plugin manifest, to which mods add no required fields. `hooks/hooks.json` gives the path to the hooks module. The hooks module itself, such as `hooks/register.js`, is the mod's entry point.

```text
.claude-plugin/plugin.json
hooks/hooks.json
hooks/register.js
```